Recognizing competencies that learners gain through non-linear pathways, and offering that recognition to learners worldwide, was the three-year goal that the education nonprofit Pratham held when Anthropic published its customer story on the organization. The intended result was described as a learning and credentialing engine. Pratham planned to get there by evolving a tool it had already built, the Claude-powered practice assessment system known as the Anytime Testing Machine, or ATM.